A developer building an agent that reads customer emails has logging and alerts in place, and asks whether that covers her. Anthropic's Zero Trust for AI agents guide draws a line between two kinds of defense. Monitoring and response catch threats after they emerge, while prevention stops them before they start. Prevention works at two points. Input validation blocks manipulation attempts at the boundary, rejecting malicious instructions before the agent processes them. Output controls constrain what the agent can produce, limiting data leakage and harmful actions even when attackers succeed in compromising the agent's behavior. Her alerts belong to the first kind of defense, so checks on what enters and leaves the agent remain separate work.